**`clear_at` on Claude Sonnet 5: supported?**

No. Claude Sonnet 5 is not listed on the Mid-conversation system messages page, which names the Claude models that accept `role: "system"` messages partway through a conversation. `clear_at`, `tool_addition` and `tool_removal` come with those messages, so all three are unavailable on Claude Sonnet 5, and a request carrying them is a shape the model does not accept. Sonnet 5 is one example, so check that page for each model you route to. If a Claude API conversation already holds such messages, leave them out of the Sonnet 5 requests only, carry the instructions and tools still in force in top-level `system` and `tools`, and keep the messages in your stored history.